**When a short advisor update is enough**

Some agents in Claude Managed Agents (beta) let you swap the advisor's model, meaning the second model the agent consults, without restating the rest of the multi-agent configuration. You send the block's `type` plus the `advisor` setting with its new model, and anything else stored in the block survives unchanged. Whether this works depends on the type shown in the `multiagent` block (`Multiagent` in C# and Go) of the retrieved agent. The keep-the-rest behavior belongs to the `multiagent_20261001` type; with `coordinator`, omitted settings fall back to defaults.